`permissions.deny` in a Claude Code `settings.json` can combine file rules and command rules in one array. The configuration below denies reads of `.env` files, the `secrets` directory and a credentials file, and it blocks `curl` commands. The Bash rule matches the command as Claude writes it, so `/usr/bin/curl` is not stopped by it.

```json
{
  "permissions": {
    "deny": [
      "Read(./.env)",
      "Read(./.env.*)",
      "Read(./secrets/**)",
      "Read(./config/credentials.json)",
      "Bash(curl *)"
    ]
  }
}
```